**Starting a fresh C# project on Sonnet 4.6, maybe Fable 5.2 later. Should I go with a fixed token allowance for reasoning or this "adaptive" thing?**

Choose adaptive. Adaptive thinking is the recommended mode for Claude 4.6+ models: Claude decides dynamically when to think and how much, so your code picks no token count. In the Anthropic C# SDK the class is `ThinkingConfigAdaptive`, set on the `Thinking` property of `MessageCreateParams`, and it is the one to use for Fable / Mythos 5/5.1/5.2, Opus 4.6+ and Sonnet 4.6+.

The fixed allowance, `new ThinkingConfigEnabled { BudgetTokens = N }`, suits neither of your models. It is deprecated on Sonnet 4.6 (and Opus 4.6), and Fable 5.2 rejects it with a 400, as do the other Fable / Mythos 5/5.1/5.2 models, Opus 4.7+ and Sonnet 5+.